When a project in standalone Claude Design can't be edited, look for a banner. Without one, the user may have only view access, or their individual plan may have ended, which still lets them move, download, or delete their own projects. A banner saying the project moved is the most likely finding. It may name a person to ask for sharing, and Claude may report "This artifact is private," in which case "Request access" helps (or an organization admin, absent that button). The banner's route to the working artifact is "Open in Claude."